Professor Daniel MacArthur of the Centre for Population Genomics told Anthropic that sequencing is not what stands between families and a rare disease diagnosis, since generating a sequence of all 3 billion letters of DNA is now straightforward. He located the bottleneck in interpreting the genetic variants found in that sequence. The standard process depends on a small group of experts pulling together information from databases, clinical registries, published literature and computational predictions. It can take many hours per variant, a patient may have multiple variants, and in his words, "It just doesn't scale."